**A 503 when reading the Claude Tag settings that apply**

When a caller asks which Claude Tag settings apply in a Slack channel or workspace and one settings level cannot be read, Anthropic's beta Organization API answers 503 instead of resolving against that level. When listing, pagination is tied to the same choice: a `page` cursor will not resume a request whose `include_inherited` value differs. The option that places the applied values in `settings` is `include_inherited=true`, available on List Slack Channels, Get Slack Channel, List Slack Workspaces and Get Slack Workspace:

```
GET /v1/organizations/claude_tag/slack_channels
GET /v1/organizations/claude_tag/slack_channels/{id}
GET /v1/organizations/claude_tag/slack_workspaces
GET /v1/organizations/claude_tag/slack_workspaces/{id}
```